In the Actions tab of a vending-machine operator's repository, the developer wants one deploy run per merge. The workflow triggers on pushes to `main`, and it also pushes to `main` itself at the end, which could set it off a second time.

That final push is necessary. `ant apply`, the `ant` CLI command that keeps Claude API resources in line with files, writes resource IDs to the lockfile `claude-lock.json`, and the updated file has to be committed to the default branch after each job.

The answer is to exclude that file from the push trigger with `paths-ignore`:

```yaml
name: ant apply
on:
  push:
    branches: [main]
    paths-ignore: [claude-lock.json]
```

With this filter, the workflow's own lockfile commit doesn't start another run. A push that changes a resource file, such as `agents/restock-planner.md`, still starts the workflow as before.